A developer building an automated code-cleanup service is happy for the agent to work freely, with one exception: shell commands should wait for a person. Making every tool ask for approval would be far too slow.

Claude Managed Agents (beta) handles this with a per-tool override. A permission policy decides when an enabled tool runs. The toolset's `default_config` sets the policy for all its tools, and the `configs` array (`Configs` in C# and Go) replaces that default for the tools it names. In Python:

```python
tools = [
    {
        "type": "agent_toolset_20260401",
        "default_config": {
            "permission_policy": {"type": "always_allow"},
        },
        "configs": [
            {
                "name": "bash",
                "permission_policy": {"type": "always_ask"},
            },
        ],
    },
]
```

Pass this list as the `tools` configuration when creating the agent. Each bash call then needs confirmation, while the remaining tools in the agent toolset run unchecked.